**Our usual practice is to allowlist exact hostnames. Can I just enter `claudemcpcontent.com` so MCP Apps work in Claude Desktop?**

Keep the wildcard. The entry you need is:

```
*.claudemcpcontent.com
```

Claude Desktop and claude.ai render some tool results as interactive widgets inside the conversation, and MCP Apps, which some connectors provide, are among them. These widgets are served from subdomains of `claudemcpcontent.com` that are generated, so the rule has to match the subdomains and not only the bare domain name. If your policy rules out the wildcard and the subdomains stay blocked, Claude Desktop and claude.ai still function, but the widgets won't load in conversations.